# Code Review: A Claude Code Deep Link With Too Many Parameters

A teammate submitted this URL for a button meant to open Claude Code in Claude Desktop (macOS, Windows, or Linux) through the `claude://` scheme:

```
claude://code/new?prompt=Fix the failing test&folder=/Users/me/repo&folder=/Users/me/lib&file=/Users/me/repo/log.txt
```

**Encoding: must fix.** Claude Desktop deep links require every parameter value to be URL-encoded. The spaces should become `%20`, and the slashes in each path should become `%2F`.

**`prompt`: fine as written.** On `claude://code/new`, `prompt` is accepted as an alias for `q`, the optional text that prefills the composer. If this text is ever generated from a long log, remember that prompt text in `q` is cut to roughly 14,000 characters.

**Second `folder`: remove it.** For a Claude Code link, `folder` is the absolute path to use as the working directory, and only the first value is applied today. `/Users/me/lib` would not be applied. The user is also asked to confirm the first folder before Claude Desktop uses it.

**`file`: remove it.** The Claude Code link accepts this parameter, but it is not currently supported there, so the button should not depend on it to attach `log.txt`.

The corrected link:

```
claude://code/new?q=Fix%20the%20failing%20test&folder=%2FUsers%2Fme%2Frepo
```

**Likely origin of the mix-up.** Repeated parameters belong to the Claude Cowork link. On `claude://cowork/new`, both `folder` and `file` are optional absolute paths to attach, and either can appear several times to attach more than one item. Claude Desktop asks for confirmation of each folder before using it.